**I thought `approval_required` or `organization_not_eligible` would come back as 403 when I update a Workspace on the Claude API. My handler never fires. What's wrong?**

Both are HTTP 400 codes, so a 403 branch won't catch them. On the beta Update Workspace endpoint (POST `/v1/organizations/workspaces/{workspace_id}`), the 400 codes include this group:

- `access_transparency_required`
- `approval_required`
- `baa_confirmation_required`
- `grant_required`
- `human_review_not_available`
- `organization_not_eligible`
- `workspace_policy_violation`

Match on the value of `error.details.error_code` in the response body to identify them. They share status 400 with the endpoint's codes that name storage, external keys and user profiles. The only endpoint-specific code with status 403 is `sandbox_egress_restricted`.